An accounting firm's staff handbook has dozens of policy paragraphs, and employees ask one question at a time. The Python developer building the lookup isn't sure whether the paragraphs and the question should be converted to numbers in the same way.

With Voyage AI embeddings (vectors that represent the meaning of text, from a third-party provider, since Anthropic offers no embedding model), both go through `embed()` with `voyage-4`, but the `input_type` argument marks the role. The stored paragraphs take `"document"`. The employee's question takes `"query"`. The lone question is still wrapped in a list, and `[0]` pulls out its vector, the first in the result.

```python
import voyageai

vo = voyageai.Client()
documents = ["Vacation requests go to your manager.", "Expense reports are due monthly."]
query = "Who approves time off?"

doc_embds = vo.embed(documents, model="voyage-4", input_type="document").embeddings
query_embd = vo.embed([query], model="voyage-4", input_type="query").embeddings[0]
```